**Q: In scvi-tools 1.x, is `scvi.model.SCVI.setup_anndata` the one setup call for every model, including scANVI, totalVI and PeakVI?**

No. In scvi-tools 1.x each model has its own setup method, as the scvi-tools environment reference in Anthropic's Bio-Research plugin shows. scVI takes `layer` and `batch_key` and is set up before the model is created. scANVI adds `labels_key="cell_type"`. totalVI takes `layer` and `protein_expression_obsm_key="protein"`, and the PeakVI example passes only `batch_key`. Here `adata` is your dataset.

```python
# scVI
scvi.model.SCVI.setup_anndata(adata, layer="counts", batch_key="batch")
model = scvi.model.SCVI(adata)

# scANVI
scvi.model.SCANVI.setup_anndata(adata, layer="counts", batch_key="batch", labels_key="cell_type")

# totalVI
scvi.model.TOTALVI.setup_anndata(adata, layer="counts", protein_expression_obsm_key="protein")

# PeakVI
scvi.model.PEAKVI.setup_anndata(adata, batch_key="batch")
```